The business-pulse skill in Anthropic's small-business plugin permits a Slack write only after the owner gives a specific "yes + channel name," and it tells Claude never to assume. At the end of the pulse, the skill's business briefing, Claude is to ask:

```
Claude: [at end of pulse]
        "Want me to post this to Slack? If so, which channel?"
```

The reason is that Slack posts go to channels other people can see, so auto-posting without confirmation could embarrass the owner or spam a team.